**Could someone show me a safe loop, in Python, for finding the file that an Agent Skill produced? I'd rather check types than index blindly.**

Check the type at two levels before reading the ID. Here `response` is the result of a Claude Messages API `client.messages.create` call that used a Skill and the code execution tool:

```python
file_id = None
for block in response.content:
    if block.type == "bash_code_execution_tool_result":
        if block.content.type == "bash_code_execution_result":
            for output in block.content.content:
                file_id = output.file_id
```

Starting from `None` lets you test `if file_id:` afterward. The first check selects results from the Bash sub-tool that runs the Skill's code, the second confirms the inner result type, and the last loop reads `file_id` from each output item. These are the result types that current code execution tool versions, such as `code_execution_20260521`, return.